**Worked example: following one order lookup from question to answer**

A support agent built on Claude Managed Agents is asked where an order is. The answer lives in an internal fulfillment system, so the team exposes it as a custom tool, meaning a tool that their own code executes. The feature is in beta on the Claude API and Claude Platform on AWS, under the beta header `managed-agents-2026-04-01`.

Before any session runs, the agent's `tools` list holds this entry:

```json
{
  "type": "custom",
  "name": "get_order_status",
  "description": "Look up an order in the internal fulfillment system by order ID.",
  "input_schema": {
    "type": "object",
    "properties": {
      "order_id": { "type": "string", "description": "The order ID" }
    },
    "required": ["order_id"]
  }
}
```

The four fields are `type`, `name`, `description` and `input_schema`. Declaring the tool is the first half of the setup. The second half is registering an implementation with the worker in the team's self-hosted sandbox, under the same name, `get_order_status`.

The call then proceeds in this order:

1. The agent emits an `agent.custom_tool_use` event for `get_order_status`.
2. The agent waits for a matching result.
3. The sandbox worker runs the registered implementation.
4. The worker posts a `user.custom_tool_result` event, which is what the agent was waiting for.

Now change one detail: suppose the worker registered its function as `order_status`. A worker answers only the tools registered with it, so it has nothing for `get_order_status`. If no other worker or client serves that tool, the session pauses with the stop reason `requires_action`, and it stays paused until something posts the result.